To decide whether an untested Claude model tier at low effort is cheap enough to run, take the token counts already measured on some low-effort cell and price them at that tier's token rates. Token counts from a different effort level are the wrong input, and a guess built only on prior expectations is ruled out. The same recipe holds at any effort level: measured tokens at the candidate's effort times the candidate tier's prices. In a model × effort cost search this basis is called billing texture.